**Q: I can't tell which AWS region our Bedrock client runs in. For the `anthropic` 1.x upgrade, can I hardcode `us-east-1` and move on?**

Don't guess. On the `anthropic` Python SDK 1.x, `AnthropicBedrock()` and `AsyncAnthropicBedrock()` raise `ValueError` at construction when no region can be found. Check env files, Dockerfiles, deployment manifests and AWS profile config first. If none provides a region, the call site needs `aws_region=` or `AWS_REGION` set to the real one. Use `"us-east-1"` only after the owner confirms that the old implicit default was what you actually ran on.

Raise a second question with the owner too: streams no longer yield `amazon-bedrock-invocationMetrics` frames. Code that filtered them out can be deleted, but code that consumed them loses that data.